A telescope-scheduling assistant for an amateur astronomy club was tuned on Claude Mythos 5.1, and its maintainer may later try Claude Mythos 5.2. When clouds roll in during an observing chat, new planning rules have to take effect without resetting the cached conversation. The club has accounts with several cloud providers.

The maintainer needs mid-conversation system messages: `{"role": "system"}` entries appended to `messages` in the Messages API, which leave the cached prefix unchanged. Both Mythos versions have the same coverage among the club's options. They support the feature on Amazon Bedrock (bedrock-runtime), Claude Models on Google Cloud (Google managed) and Microsoft Foundry (hosted on Anthropic). On bedrock-runtime, requests go through InvokeModel, because Converse is not supported.

Two options drop out. Neither Claude Mythos 5.2 nor Claude Mythos 5.1 is listed for Claude Platform on AWS or for Microsoft Foundry (hosted on Azure).